`events FILE`, a command of Anthropic's `axt-verify`, shows at any later date that exported Access Transparency events, or an auditor's sample, remain committed in the beta transparency log under the current signed checkpoint. Its proof concerns the log and your copies. Since the command never re-reads the Compliance API Activity Feed, it cannot reveal that an older event was removed from the feed or rewritten there. Detecting that takes a fresh export of the same range, compared with the copies you kept. The fresh export can itself be passed to `events FILE`.